"Only Anthropic can get in, so the lift-status server can trust whatever arrives." That was the reasoning of a ski resort's developer, who left caller checks out of a tool that opens and closes lifts in the operations system.

The reasoning fails for an MCP tunnel in Claude Enterprise, which carries Claude's tool calls to servers inside a company's network. Anthropic does restrict access to the tunnel, and that restriction stops callers on the internet. A system positioned between Anthropic and the resort's proxy, however, can still send the proxy requests of its own. The TLS session that encrypts this hop doesn't prove that Anthropic sent a given request.

The fix belongs on the MCP (Model Context Protocol) server: every such server must authenticate its callers, so the developer should require OAuth on the lift-status server.